**Position decides whether an assistant message is accepted**

Take two Claude API requests to a Claude 4.6 model. In the first, an assistant message sits in the middle of the conversation and a user message comes last; that placement is unaffected. In the second, the final message is a half-written assistant reply left for Claude to finish, and the API rejects it with a 400 error. That second pattern is called a prefilled response on the last assistant turn. Later models and Claude Mythos Preview reject it too.